**Design note: safeguards for a Claude bash tool service**

*Context.* Our Python service exposes the bash tool (`bash_20250124`) on the Claude API. With this tool, Claude chooses the command and nothing more. The shell process, the timeout and the safety checks are ours to supply, and this note records how we supply them.

*Isolation.* The whole bash session runs in a container or a virtual machine. This is the real control, and the command filter below does not replace it.

*Credentials.* Child commands would otherwise inherit the service's Anthropic credentials, so bash starts through `/usr/bin/env` with three variables unset:

```python
keys = ["ANTHROPIC_API_KEY", "ANTHROPIC_AUTH_TOKEN", "ANTHROPIC_IDENTITY_TOKEN"]
unset = [arg for key in keys for arg in ("-u", key)]
process = subprocess.Popen(
    ["/usr/bin/env", *unset, "/bin/bash"],
    stdin=subprocess.PIPE,
    stdout=subprocess.PIPE,
    stderr=subprocess.STDOUT,
    start_new_session=True,
    text=True,
)
```

*Hung commands.* A timeout is mandatory. When it fires, it kills the shell plus everything the shell launched, and the session is restarted. The `start_new_session=True` argument supports this by placing bash in its own process group, so no child is out of reach.

*Command filtering.* We list what is allowed. Listing what is forbidden was rejected because such a list misses whatever we failed to anticipate. We also decide explicitly which shell operators to accept.

*Known limit.* A filter built on `shlex.split` catches `&&`, pipes and redirection only when spaces surround them. In `cat data.txt|grep x`, the pipe hides inside the token `data.txt|grep` and gets through. We treat the filter as a tripwire for plain mistakes.